# Worked example: preinstalling packages in a Managed Agents cloud sandbox

Suppose an agent on Claude Managed Agents (beta) will analyze data with pandas, NumPy and scikit-learn, and also needs the Node.js package Express. The environment, which is the configuration for the agent's sandbox, can list these under `packages`, and they are installed before the agent uses the sandbox. With the Python SDK:

```python
environment = client.beta.environments.create(
    name="data-analysis",
    config={
        "type": "cloud",
        "packages": {
            "pip": ["pandas", "numpy", "scikit-learn"],
            "npm": ["express"],
        },
        "networking": {"type": "limited", "allow_package_managers": True},
    },
)
```

**Which manager runs first?** Although `pip` is written first in this config, `npm` runs ahead of it. The sequence is alphabetical: apt, cargo, gem, go, npm, pip.

**Why is `allow_package_managers` there?** The environment uses `limited` networking, the mode that restricts outbound access. Combining `packages` with `limited` requires that flag to be `true`. Without it, the API refuses the request with a 400 error.

**How would versions be fixed?** The names above are unpinned, but specific versions can be given. Six managers are supported, and their entries look different:

| Key | Installs | Sample entry |
| --- | --- | --- |
| `apt` | System packages through apt-get | `"graphviz"` |
| `cargo` | Rust packages | `"hyperfine@1.18.0"` |
| `gem` | Ruby packages | `"rails:7.1.0"` |
| `go` | Go modules | `"golang.org/x/tools/cmd/goimports@latest"` |
| `npm` | Node.js packages | `"express@4.18.0"` |
| `pip` | Python packages | `"sqlalchemy==2.0.30"` |

To hold Express at 4.18.0 in this example, change the npm list to `["express@4.18.0"]`.